A developer raises the output limit of a Claude request in Rust, keeps the default timeout, and sees the call fail without the request ever being sent. In the Claude API Rust SDK this happens to the non-streaming `create()` when `max_tokens` is above 21,333. The fix is to stream the request through `create_stream()`:

```rust
let mut stream = client.messages().create_stream(params).accumulate().await?;
let message = stream.final_message().await?;
```

Because `accumulate()` has the stream build the final message, the developer still ends up with one complete response in `message`.